**Q: Anthropic Go SDK. Have a `SearchResultBlockParam`. What do I wrap it in for `NewUserMessage`?**

Wrap it in `anthropic.ContentBlockParamUnion`, a union struct that stands for one content block, and set its `OfSearchResult` field to a pointer to your struct. The result is a Claude API `search_result` block, which passes your own retrieved text to Claude:

```go
result := anthropic.ContentBlockParamUnion{OfSearchResult: &anthropic.SearchResultBlockParam{
    Source:    "https://docs.example.com/shipping",
    Title:     "Shipping times",
    Content:   []anthropic.TextBlockParam{{Text: "Orders ship within two business days."}},
    Citations: anthropic.CitationsConfigParam{Enabled: anthropic.Bool(true)},
}}

msg := anthropic.NewUserMessage(result, anthropic.NewTextBlock("When will my order ship?"))
```

Note the `&` in front of `anthropic.SearchResultBlockParam`: `OfSearchResult` takes a pointer. The union value then sits in `anthropic.NewUserMessage` alongside ordinary blocks such as the text block that holds the question.